**Why the logged MCP server address has no path**

Anyone matching auto-connect (enterprise managed authorization) changes in the Claude Compliance API against a full MCP server address will find only the scheme, the host and a non-default port, since the path portion is always left out. Older entries from `GET /v1/compliance/activities` may show nothing: activities that predate the origin-only limit carry null, as do those where the address was unavailable. This origin, captured when the settings changed, is the `mcp_server_url` field of the `mcp_server_managed_auth_updated` activity.